**Reference guide: permanent deletion of EFS transcripts and review files**

*Question: in a customer-held Amazon S3 bucket for Enterprise Frontier Safeguards (EFS) on Claude Platform, which Anthropic sessions can permanently delete transcripts or review files?*

Deletion on the transcripts and review IAM roles depends on the source identity, the job name attached to a session when the role is assumed. Find the prefix, then read across.

| Prefix | Role | Identity that deletes |
|---|---|---|
| `transcripts/` | transcripts | `anthropic-efs-transcripts-removal` |
| `transcripts/test-setup/` | transcripts | also `anthropic-efs-transcripts-check`, for setup probes |
| `review-cases/`, `review-summaries/`, `review-notices/` | review | `anthropic-efs-review-removal` |
| `review-responses/` | review | none |

On the transcripts role, the removal identity lists versions with `s3:ListBucketVersions` and deletes them with `s3:DeleteObjectVersion`. The check identity writes, lists and deletes within its probe prefix only. The plain `anthropic-efs-transcripts` identity writes and does not delete.

On the review role, the removal identity's S3 actions stop at listing versions and deleting them. `anthropic-efs-review-cases` and `anthropic-efs-review-responses` cannot delete, and each has all the remaining grants.

Opening a removal session takes two passes. First, the caller must meet the general trust conditions: a role in AWS account 804820989669, not under a path, matching `anthropic-storage-broker-*` (transcripts) or `anthropic-review-broker-*` (review), with Anthropic's `aws:PrincipalOrgID`, the external ID and a listed source identity. Second, it must escape the `OnlyNamedRolesMayRemove` deny statement. Just `anthropic-storage-broker-transcripts` does so for transcript removal, and just `anthropic-review-broker-cases` and `anthropic-review-broker-aws` do so for review removal.